Before sizing batch requests for outputs of up to 300,000 tokens, check which Claude model they target. The higher `max_tokens` ceiling in the Message Batches API, which handles Messages API requests asynchronously, is a beta available only on supported models. Two models are explicitly excluded: Claude Opus 5.6 and Claude Sonnet 5.6. The beta in question is `output-300k-2026-03-24`, enabled in the Claude Java SDK with `.addBeta("output-300k-2026-03-24")`, and adding it gives no 300,000 cap for either of those two models.